**`chart_04_revenue_by_geography_stacked_bar.png`**

`chart_04_revenue_by_geography_stacked_bar.png` is the output of the revenue-by-geography chart in Task 4 of the initiating-coverage skill, found in the equity-research plugin of Anthropic's `anthropics/financial-services` repository. Titled "Figure 4 - Revenue by Geography (2020-2029E)", it stacks North America, Europe, Asia-Pacific and Rest of World through successive `ax.bar` calls of width 0.6. Each layer's `bottom` argument is the cumulative sum of the layers beneath it.

```python
width = 0.6
x = np.arange(len(years_labels))

p1 = ax.bar(x, north_america, width, label='North America', color='#1f77b4')
p2 = ax.bar(x, europe, width, bottom=north_america,
            label='Europe', color='#ff7f0e')
p3 = ax.bar(x, asia_pacific, width,
            bottom=np.array(north_america) + np.array(europe),
            label='Asia-Pacific', color='#2ca02c')
```